Removal of the `cma-sandboxes` Helm chart for Claude Managed Agents (beta) takes more than one command. First stop the dispatcher and delete the sandboxes, following the order in the Removal section of the install guide in the `anthropics/anthropic-cli` GitHub repository. Running `helm uninstall` without those steps deletes the chart's network policies while the sessions' sandboxes keep running with no policies around them.